To trace what admins have done to an organization's GitHub Enterprise (GHE) configurations, query the Compliance API endpoint `GET /v1/compliance/activities`. A newly added configuration appears as `ghe_configuration_created`, an edit appears as `ghe_configuration_updated`, and a removal appears as `ghe_configuration_deleted`. All three types include the string `ghe_configuration_id`, so one configuration's history can be grouped by that value, and the `actor` field shows who made each change.